### Minimal reply for a permitted custom tool

*Managed Agents, Python. Event says `evaluated_permission == "allow"`. Shortest correct handler?*

One event is enough. Execute the tool and post its output as a `user.custom_tool_result`, pointing back at the `agent.custom_tool_use` event through its `id`:

```python
client.beta.sessions.events.send(
    session.id,
    events=[{
        "type": "user.custom_tool_result",
        "custom_tool_use_id": event.id,
        "content": [{"type": "text", "text": call_tool(event.name, event.input)}],
    }],
)
```

`call_tool` is not part of the Anthropic SDK. You write it: it receives the tool's name and input from the event and returns the text for the result. In Claude Managed Agents, a call already evaluated as `"allow"` needs no `user.tool_confirmation`; that event belongs to calls marked `"ask"`. The `client.beta` prefix is there because these methods live in the SDK's beta namespace.